A head of biostatistics has a standing objection to AI-written analyses: the same system that produces a figure usually vouches for it too. Before his team tries an automated estimate of a study's odds, he asks who reviews whom.

The Clinical Trial Forecast skill, from Anthropic's anthropics/life-sciences repository, divides the work. Separate sub-agents, meaning helper agents that each take a step, do each step, so no agent checks its own work.

A run in Claude Science moves through five phases in this order:

1. Registry
2. Trial cards
3. Research
4. Model
5. Report

The separation shows up at several points. A second agent checks the numbers on the trial cards, a critic reviews the simulation built in the Model phase, and the Report phase checks and corrects each headline claim after the report is written.